The `exhausted` error from outside a model request, a `session.error` event with a `retry_status` of type `exhausted`, isn't limited to the primary thread in Claude Managed Agents (beta) sessions with async tools. It can come while the server starts to run any thread again. That moment can be right after you answer a call or send a message. The thread then goes idle, with either `requires_action` or `retries_exhausted` on the idle event.